A consultancy manages Claude organizations for a retailer and a publisher. Its automation stores one hardcoded identifier for the Claude Opus 5.5 limits and was about to reuse it for both clients.

That plan breaks, because in the Rate Limits API these IDs differ among organizations. Setting workspace limits uses `POST /v1/organizations/workspaces/{workspace_id}/rate_limits/{rate_limit_id}`, where `rate_limit_id` is an `rlt_...` value such as `rlt_01NwFawrTvAijwqn8AjKVBPS`. It identifies a rate limit group's entry and can be read from either of two places:

* the `id` of the group's entry from the organization rate limits endpoint
* the `rate_limit_id` of the group's entry from the workspace list endpoint

The automation should run the lookup in each organization it manages, using Admin API credentials. The nested `group.id`, which starts with `rlg_`, is a different value. Setting limits isn't available on Claude Platform on AWS.